An IT administrator, Nadia, is about to roll out a check on the shell commands that skills run while loading. Her developers use Claude Code in the terminal, the desktop app, and VS Code, and some haven't updated in weeks.

The check uses the `PreSkillShellCommand` hook event, which runs before these injected commands. It requires Claude Code v2.1.332 or later, and that minimum also covers the desktop app and the VS Code extension.

Order matters for her rollout. Nadia should update every installation first and add the hook afterward, because earlier versions run injected commands without calling the hook. A developer on an old version would have the configuration in place and none of its protection. Instead of chasing people to upgrade, she can enforce a minimum version with `requiredMinimumVersion`.